# Design Note: What an Example Set for Claude Should Hold Constant

**Context.** An app on Claude Platform drafts replies to customer reviews for a coffee company. Its prompt includes examples, each one a review followed by the reply that the roaster, Sam, posted.

**Governing behavior.** Claude can copy any trait that all the examples share, wanted or not. Sam's replies are all brief, so the drafts come out brief. Had every reply finished with brewing advice, Claude might hand such advice to a customer who asked for none.

**Rule.** Format and tone stay identical across examples, and everything else varies. Here, the short plain-text reply and Sam's signature are fixed, while the product, the rating and the subject of the review change from one example to the next.

**Hard case.** The set includes one unusual message, because an example can show Claude what to do when a review is difficult to answer:

```text
<example>
Product: House Espresso, ground
Rating: 3 out of 5
Review: Meh.

Fair enough. Tell me how you brew it and I'll point you at a better bag.
Sam
</example>
```

The `<example>` tags mark the pair as a sample rather than an instruction.

**Editing pass.** Before the set goes into the prompt, someone reads all the replies side by side and removes anything that repeats by accident. A mention of brewing in the single "Meh." reply is not a pattern across the set. A brewing tip in every reply would be, and it would be taken out.